Which model should answer next? That is the choice facing a developer of a wilderness survival guide after a backup model handles one question. The app uses server-side `fallbacks` on the Claude API along with a message thread (beta, header `message-threads-2026-08-12`), where the server holds the conversation. A response with a `fallback_message` entry in `usage.iterations` is not stored, because a thread keeps one model, so a new thread is needed either way.

The first route is to send the full conversation, including the fallback response and your next message, in a new create request (`"thread": {"type": "create"}`) while keeping the server-side fallback beta header. The SDK's thread helper does this for you.

The second route stays on the fallback model. Start a new thread with `model` set to the model named in the `fallback_message` entry, and leave `fallbacks` out.